Twenty-three search tools and a single Documentation tool, 24 in all, make up the toolset of one government procurement integration for Claude. Every search tool's name starts with the prefix Search_, as in Search_Vendors or Search_Major_Defense_Programs. Their subjects run from federal contracts and grants to state and local contracts, defense programs, vendors, contacts, files, news and category codes. The integration that provides them is GovTribe, listed in the Claude marketplace.